The Box connector for Claude includes five tools whose names begin with `ai_`. Three are for question answering: `ai_qa_single_file`, `ai_qa_multi_file` and `ai_qa_hub`. The other two are for extraction: `ai_extract_freeform` and `ai_extract_structured`. The connector links Claude to enterprise content in Box, and administrators manage which of its tools are available.